**Who opens the connection, and for how long: event delivery in Claude Managed Agents**

An application can learn what a Managed Agents session is doing in three ways. They differ in which side starts the request and how long the request lives.

With *streaming*, your client calls `GET /v1/sessions/{id}/events/stream` and receives Server-Sent Events (SSE) in real time. This connection is long-lived by design. The server emits periodic heartbeats so that the connection stays alive.

With *polling*, your client calls `GET /v1/sessions/{id}/events` and gets one page of the session's event list. Two query parameters control paging: `page`, and `limit`, whose default is 1000. This is an ordinary paginated GET. It is not a long-poll, so it does not wait for new events before answering, and it returns immediately.

With *webhooks*, the direction reverses. Anthropic sends a POST to your HTTPS endpoint when a session changes state. You register the webhook in the Console. Each payload is HMAC-signed and thin, meaning that it holds IDs only.

The two GET paths differ only by the `/stream` suffix, yet they behave in opposite ways. A response from the streaming path that stays open is working as intended. A response from the paginated path should never linger. When a call that you believe targets the paginated list delivers its headers and then hangs, there are two likely explanations: the request went to `/events/stream` by mistake, or the server has stalled. Check the URL first. If the path is correct, report the stall instead of treating it as a problem in your client configuration.